# Questions and Answers: Configuration-Driven Hooks in plugin-dev

**What is a configuration-driven hook?**
It is a Claude Code hook script that uses a JSON configuration file to control its behavior. The pattern is number 10 in the hook patterns reference of the hook-development skill, one of the skills in the plugin-dev toolkit in Anthropic's claude-plugins-official repository.

**What does the sample configuration contain?**
The file `.claude/my-plugin.local.json` holds three keys: a boolean named `strictMode`, a number named `maxFileSize`, and an array of paths named `allowedPaths`.

```json
{
  "strictMode": true,
  "maxFileSize": 500000,
  "allowedPaths": ["/tmp", "/home/user/projects"]
}
```

**Does the example script use all three keys?**
No. It loads `strictMode` and `maxFileSize` only. Although `allowedPaths` appears in the sample file, nothing in the example script reads it.

**How does the script refuse content that is too large?**
In strict mode, the script stores the length of the tool input's content in `file_size` and tests it against `max_file_size`, the configured limit. If the content exceeds the limit, it denies the operation:

```bash
if [ "$file_size" -gt "$max_file_size" ]; then
  echo '{"decision": "deny", "reason": "File exceeds configured size limit"}' >&2
  exit 2
fi
```

The denial has two parts. A JSON object with a `decision` of `deny` and a `reason` is written to stderr through `>&2`, and the script then exits with code 2.

**When is the pattern a good fit?**
The plugin-dev reference names four situations: user-configurable hook behavior, per-project settings, team-specific rules, and dynamic validation criteria.